Blank output is what a developer at a marina management company gets when asking one long-running deployment which signing authority it relies on. Another deployment answers with a value that the administrator can't locate.

Neither result shows that a certificate authority (CA) is unused. On a Claude Enterprise MCP tunnel, the proxy can use an old CA that the fingerprint command doesn't print. When an install that has ever connected to the tunnel prints nothing, or prints a fingerprint that an Owner doesn't find under **Certificates**, the developer adds the old CA's fingerprint from their records to the list of CAs in use.

Suppose the marina team kept no such record. Then nothing gets revoked, and the developer contacts their Anthropic account team. The same holds for the other cases where an old CA might still be served. Research preview tunnels must be on release 3.0.0 or later.